An executive assistant noticed that Claude had sent an email from Cowork without first asking her, something it had always done before. She raised it with Kwame, who manages the company's third-party (3P) deployment of Claude Desktop through device management.

The cause is a `toolPolicy` change for the built-in Microsoft 365 connector in Claude Desktop v18.57950.1 (2026-12-08). From that release, an `allow` that names a tool that sends mail, changes events or posts in Teams counts if it is set by device management or the Admin Console. Chat and Cowork on people's computers then don't ask, even if the `allow` was set earlier. An older entry in Kwame's configuration could therefore have taken effect with the update. To keep approval for such a tool, he uses `ask` in `toolPolicy` in place of `allow`.